**Briefing: Questions About MakeBox for GoHighLevel's Connector and Review Skills**

*What does the plugin connect to?*
MakeBox for GoHighLevel, listed in the Claude marketplace, brings the GoHighLevel CRM (customer relationship management system) into Claude. It ships with a connector called Makebox Ghl, and the address that connector reaches is `mcp.makebox.ai`.

*Can it show which AI agents exist in GoHighLevel?*
The skill `makebox-ghl-ai-agents` covers that. Its description reads: "Inspect available GoHighLevel AI agents and knowledge-base resources in an authorized location." Both the agents and the knowledge-base resources are therefore examined within a location that has been authorized.

*Which skill handles financial records?*
That is `makebox-ghl-commerce-finance`, which reviews GoHighLevel products, invoices, payments and commerce information. The condition attached to it is an authorized workspace.

*Where do sales opportunities fit?*
They are grouped with scheduling. The `makebox-ghl-calendar-sales` skill reviews sales opportunities and pipelines alongside calendars and appointments, in an authorized location. A question about an open opportunity matches this skill, while a question about an invoice or a payment matches `makebox-ghl-commerce-finance`.

*How do the three skills differ in wording?*
The plugin's listing uses the verb "inspect" for `makebox-ghl-ai-agents` and "review" for both `makebox-ghl-commerce-finance` and `makebox-ghl-calendar-sales`. It also names the scope differently: the AI agents skill and the calendar and sales skill work in an authorized location, while the commerce and finance skill is described as working in an authorized workspace.